Whether each participant's data will appear in listings organized by measure and by time point is something a trial protocol should declare. Protocol writers who follow FDA-Clinical-Protocol-Template.md, the template for Phase 2 and 3 trials used by the anthropics/healthcare clinical-trial-protocol skill, record that decision among the statistical analyses, in Section 9.4.8, Tabulation of Individual Participant Data.